**Trading context space for results that stay available**

Testing may show that Claude needed output from one tool after tool result clearing (`clear_tool_uses_20250919`, in the Claude API's context editing beta) had removed it. A developer can exempt that tool from clearing altogether. The cost is space: its results remain in the prompt and keep consuming context. The exemption is made by adding the tool's name to a configuration option called `exclude_tools`. In the C# and Go SDKs the same option appears as `ExcludeTools`, and in the Java and PHP SDKs as `excludeTools`.